**The SDK browser toolset and calls to missing members**

The browser toolset, in beta in Anthropic's Python and TypeScript SDKs, handles a call to an unimplemented member without ending the run. A member is a browser action such as `zoom`, and your driver (a subclass of `BetaAbstractBrowserToolset20260801`) may skip it. A skipped member is sent to the API as disabled, unless an `execute` override changes that. Should Claude call it regardless, the SDK returns an error and the run proceeds.